Enterprise Frontier Safeguards (EFS) for customer traffic, in beta, lets either the company serving Claude or its customer hold the key and bucket. The bucket receives safety data, and the optional key encrypts the workspace's data. Anthropic recommends that the company hold both unless a customer needs their own. This choice has two further effects: it sets whom a key or bucket failure affects, and it sets whether a customer might see parts of the company's prompts.